An engineer at a food delivery company deploys everything through Argo CD and named the install that links Claude to the courier system `courier-tunnel`. The upgrade commands she finds are written for Helm and use a different name. A few conventions for Claude Enterprise MCP tunnel upgrades settle how to adapt them, unless a step says otherwise.

Helm commands assume `values.yaml` and the name `mcp-tunnel`. An install with another name substitutes it in every step and command, so she writes `courier-tunnel` wherever `mcp-tunnel` appears. Installs managed with Argo CD or `kubectl apply`, including Kustomize, follow the Helm instructions wherever their tool has none of its own, which covers her setup. A colleague who runs the tunnel with Docker Compose instead runs each command in that install's deployment directory.